Three teams report to Dele, a program manager at a mobile games studio, and each tracks its work in a different tool. He wonders whether one AI agent can be connected to all three boards, and what it could reach in each.

The GitHub repository anthropics/claude-tag-plugins, a set of plugins for @claude (Claude Tag), has three for project tracking:

- **asana** covers tasks, projects, sections and comments, with list, search and create/update operations.
- **jira** covers search with JQL, creating and transitioning issues, comments and sprints.
- **linear** covers issues, projects, cycles and teams.

Each service is a separate plugin, so Dele's workspace installs each one it needs. After adding the marketplace, the Jira plugin installs like this:

```bash
claude plugin marketplace add anthropics/claude-tag-plugins
claude plugin install jira@claude-tag-plugins
```